**Signing in to a remote MCP server with OAuth**

A remote MCP server that expects OAuth sign-in needs a client identity from Claude Desktop on 3P (third-party). That identity can be one that Anthropic hosts, a client ID that the organization owns, or a client that the app registers automatically. Administrators state which of the three applies through `oauth`, set on an `http` or `sse` entry in the `managedMcpServers` key.